`kind=unrelated` and `pattern=foreign_prefix` turn up in the failures of a library's self-service kiosk running Claude Fable 5.1. The developer spends a morning diffing system prompts and looking for trimmed messages, and finds no edit.

There is none to find. Fable 5.1 has preserved thinking on the Claude API, which ties each `thinking` block to the conversation that produced it. That pair of values means a block from another conversation was sent. It points to a session-keying bug, not a prefix edit (a change to the `system` prompt, `tools` or earlier messages).

Here the history is stored under the kiosk's terminal number, so one patron's blocks get loaded into the next patron's chat. The fix is the key itself: a fresh identifier per conversation, used for every read and write of the history.